**The `form-generation` skill in Claude for Law School Clinics**

`form-generation` is a deprecated skill in the legal-clinic plugin, titled Claude for Law School Clinics, in Anthropic's GitHub repository anthropics/claude-for-legal. During the plugin's v2 rebuild it was folded into the draft skill, which lives in `skills/draft/` and handles practice-area document generation, form population included. The skill's file carries the heading "[DEPRECATED] Form Generation → see `/draft`" and gives users the replacement command:

```
/draft [document type]
```